Anthropic's guide "Deploying Claude across your organization," which covers the deployment of Claude Cowork, addresses leaders of teams that don't write code. Its foreword opens with the line "You lead a team that doesn't write code," and it lists the work such teams do: contracts, decks, financial models, pipeline reviews, regulatory filings and executive reports.